A pull request for a theater's subtitle-editing tool is titled "future-proof the models". It trims the dates from two Claude API model IDs:

```text
claude-sonnet-4-5-20250929 -> claude-sonnet-4-5
claude-opus-4-5-20251101   -> claude-opus-4-5
```

The author expects the shorter names to outlive any retirement, but each is the same model's ID without a date. The September 30, 2026 notice for Claude Sonnet 4.5 included `claude-sonnet-4-5`, and that model was retired on Anthropic-operated platforms on November 30, 2026. The November 23, 2026 notice for Claude Opus 4.5 included `claude-opus-4-5` and set January 22, 2027 as the Claude API retirement date.

The reviewer should ask for different models. The recommended replacements are `claude-sonnet-5-6` for Claude Sonnet 4.5 and `claude-opus-5-6` for Claude Opus 4.5, or `claude-opus-5-5` if the organization can't meet Claude Opus 5.6's data retention requirement.